Every CONNECT through the standalone proxy of Anthropic's Sandbox Runtime (srt) is refused unless the host has supplied a TLS-termination CA. The host passes its PEM private key and certificate on a descriptor that `srt-proxy` reads until EOF, named with `--ca-fd <fd>`. Shutdown is also tied to the host: it holds a pipe, hands the proxy the read end, and the proxy stops once that pipe ends. This second descriptor is the lifeline, given with `--lifeline-fd <fd>`.

```sh
srt-proxy --lifeline-fd 3 --listen-fd 4 --decider-fd 5 --ca-fd 6 \
  --strip-response-header set-cookie set-cookie2
```